# Planning a session-summary mod for Claude Code

Consider a mod, a Claude Code plugin with hooks, that summarizes the conversation, posts the summary to a team service, and shows it in a pane. Each step uses the mods API (`$`) and meets a limit.

**Collecting input.** `$.session.messages()` returns the newest 4,096 entries, so the opening of a longer session is left out. Any text that the mod hands to `$.session.redact` must be 100,000 characters or fewer, since a longer call rejects.

**Generating the summary.** `$.model.complete` defaults to a `maxTokens` of 1024. A detailed report may need a higher value, and the ceiling is 64,000 or the model's output limit.

**Sending it.** One `$.http.fetch` call has 30 seconds in all, which includes redirects and the body. It follows no more than 5 redirects. The request body may be 4 MiB, measured in characters, and a larger one causes a rejection.

**Keeping it.** `$.store` has room for 4 MiB of JSON in total, so every saved summary draws on the same allowance.

**Drawing it.** On v2.1.326 or later, a `ui.render` hook may wait on mods API calls for 30 seconds per event. A fetch that uses its full time would consume all of that, before any model call. Do the slow work in another hook and let `ui.render` draw the saved result. Avoid moving it to `plugin.register`, which may wait only 10 seconds. Time in `$.ui.ask` is exempt from those 10 seconds on v2.1.326 or later. Claude Code skips a hook that runs past a time limit.